Last night Dmitri, a site reliability engineer at a travel booking firm, replaced the Cloud Storage bucket set for the `eu` region of a project that uses Claude on Google Cloud's Agent Platform. He wants to remove the old bucket but can't tell which one is in use.

The field he needs is `effective_bucket` in the Claude API's Get Google-Managed Project Data Controls response (`GET /v1/organizations/providers/google/projects/{project_number}/data_controls`, in beta, with `anthropic-beta: google-managed-data-controls-2026-09-01`, for a project his organization has proved it owns).

Every region entry in the enabled `storage` control's `status` map includes `effective_bucket`, the bucket that the region applies now, with its `bucket_name` and `project_number`. It is `null` when the region applies no bucket. While a replacement bucket is `pending` or `failed`, `effective_bucket` is the previous bucket. If Dmitri still sees the old name there, the region is still applying the old bucket.